New pods that fail to become Ready (connected to Anthropic) after a connect token switch on a Helm MCP tunnel install in Claude Enterprise call for a fallback: leave the old token in use, put the previous Secret name back, and apply that change. This is possible because you write the previous name down before editing. A successful switch ends with the old pods gone and all new pods Ready. The value edited in both directions is `tunnel.connectTokenSecret`.